Claude-powered artifacts, interactive apps in the Claude app that call Claude through an API, had already been put to use by early users when Anthropic wrote about them on July 25, 2025. Anthropic reported AI-powered games whose NPCs (non-player characters) remember conversations and adapt to player choices. It also listed learning tools that adjust to individual skill levels and provide personalized tutoring.